**Two manifests, or none, and the upload is refused**

Packing two plugins with separate manifests into one upload breaks a rule, and so does omitting the manifest: exactly one is required. It must declare a `name` of at most 64 characters. `café-menu2` fits, because lowercase letters from any alphabet, digits, and hyphens are allowed, while `Cafe_Menu` and `cafe menu` are rejected, as is other punctuation. Limits of 500 characters on `description` and 64 on `displayName` also apply. For uploads to the Claude Enterprise Plugins API, that manifest lives at `.claude-plugin/plugin.json`.